hubspot-email-performance is a diagnostic skill included in HubSpot Skills - Automations.app, a Claude marketplace plugin that supplies Agent Skills for HubSpot. Its subject is HubSpot marketing email. The listing states that it diagnoses four things about that email: delivery, clicks, unsubscribes, and downstream conversion. Marketing email is also one of the areas that the plugin's overall description names.